**Fail loudly or carry on? Trying to decide how production should handle stale thinking blocks on Claude Fable 5.2.**

The setting is `thinking.block_binding.prefix_mismatch_behavior`. It applies when a request fails the prefix check because `system`, `tools` or earlier messages changed and thinking blocks were sent back.

- `"error"` is the default and returns a 400. Keep it if a mismatch can only mean a bug in your code.
- `"drop_block"` removes the affected blocks and continues without that reasoning. It requires the `thinking-binding-controls-2026-08-01` value in the `anthropic-beta` header.

Use `"drop_block"` only as a stopgap while you fix the edits, since dropping blocks can raise output tokens. Whichever you choose, monitor it: watch the 400 errors, or the entries in `input_transformations`.